A developer maintaining a Claude Code mod has two jobs on her list. One of her hooks needs to know where a skill came from before acting on it. Separately, she wants the transcript's record of queued prompts to read differently from what was actually sent.

Claude Code 2.1.299 covers both. A mod's `skill.prompt` hook now receives four more pieces of information about the skill: its frontmatter, its source, its plugin name and its file path. Her hook can use those to tell one skill's origin from another's.

For the second job, the release added a `queue` door to the `session.append` mod hook. Through that door, a mod can make the transcript's queue records differ from the prompt as sent.